**The WeTransfer plugin for Claude only handles one file per request, right?**

No, it is not limited to one. The WeTransfer plugin in the Claude marketplace can share a single file or many files at once. In either case it uploads them to WeTransfer through your connected account and returns a ready-to-share download link. If a conversation has produced a report, a spreadsheet export and a few images, for example, you can ask for all of them to be shared together instead of making a separate request for each file.